**`srt-win profile retry-stale`**

This Anthropic Sandbox Runtime command for Windows (alpha) tries, at any time, to remove all stale profile entries: those a refresh of the user-profile read grant could not remove and reported as `profile_stale_allow`.

```
srt-win profile retry-stale
```

`initialize()` also retries them, on those paths alone, but within limits: at most every six hours, on local volumes only, and never keeping another starting session out. Its attempt is stopped after about ten seconds, so an entry on a tree too large to walk in that time is not cleared at a session start and keeps its warning.